**Identifying the resource in a webhook event from PHP**

A PHP webhook handler that reads the generic `data.id` is using a field that was deprecated on 2026-12-14, in version 1.21.0 of the Anthropic PHP SDK. In that release the event data gained identifiers named after their resources. For a session, the named field in the webhook event data is `session_id`.